**Q: After I archive a Managed Agents session on Amazon Bedrock, I'm expecting an empty response or a bare confirmation flag. What do I get back?**

You get a full session object. The beta Archive Session endpoint on Amazon Bedrock, `POST /anthropic/v1/sessions/{session_id}/archive`, returns a `BetaManagedAgentsBedrockSession`, the object that represents a Managed Agents `session` on Amazon Bedrock. It carries `"type": "session"`. Here is an excerpt from the example 200 response, with most fields omitted:

```json
{
  "id": "sesn_011CZkZAtmR3yMPDzynEDxu7",
  "status": "idle",
  "title": "Claim 2291",
  "type": "session"
}
```

If you are writing a parser for this call, plan for a session-shaped body that also includes nested parts such as `agent`, `resources`, `stats` and `usage`.